Once a year, a library's reference-desk agent has to help with the inventory audit, which calls for different instructions and an extra tool. The developer's habit is to edit the agent in the morning and undo the edit at night, hoping not to forget.

Claude Managed Agents removed the need for that on June 30, 2026, when session creation gained per-session overrides. The request that creates the session (`POST /v1/sessions`) passes `agent` with this type, together with the replacement settings:

```
type: "agent_with_overrides"
```

Five things could be replaced this way: the model, the system prompt, tools, MCP servers, or skills. The replacement applied to that single session, and the agent itself stayed unchanged. The audit session gets its own system prompt and tools, while patrons' sessions continue to use the reference-desk agent exactly as it was defined.